**Reading exercise: trace a Message Batches script line by line**

The Python program below sends one question to Claude Opus 5.6 through the Message Batches API, which processes Messages API requests asynchronously. Read it, then check your understanding against the notes.

```python
import time
import anthropic
from anthropic.types.message_create_params import MessageCreateParamsNonStreaming
from anthropic.types.messages.batch_create_params import Request

client = anthropic.Anthropic()

message_batch = client.messages.batches.create(requests=[
    Request(
        custom_id="tides",
        params=MessageCreateParamsNonStreaming(
            model="claude-opus-5-6",
            max_tokens=16000,
            messages=[{"role": "user", "content": "Explain what causes tides"}]
        )
    )
])

batch = client.messages.batches.retrieve(message_batch.id)
while batch.processing_status != "ended":
    time.sleep(60)
    batch = client.messages.batches.retrieve(message_batch.id)

print(batch.request_counts.succeeded, batch.request_counts.errored)

for result in client.messages.batches.results(message_batch.id):
    if result.result.type == "succeeded":
        msg = result.result.message
        print(next((b.text for b in msg.content if b.type == "text"), ""))
```

**What do the two type imports provide?** `Request` pairs a `custom_id` with `params`, and `MessageCreateParamsNonStreaming` holds the Messages API parameters themselves. They live in different modules, `anthropic.types.messages.batch_create_params` and `anthropic.types.message_create_params`.

**What does `create` return?** It returns a batch object with an `id` and a `processing_status`. The explanation of tides is not in it.

**Why is `retrieve` called inside the loop?** Each call fetches the batch's current state. The loop sleeps for 60 seconds between calls and stops when the status is `"ended"`.

**What does the first `print` show?** It shows how many requests succeeded and how many errored, taken from `request_counts`. The same field offers `processing`, which could be logged during the wait.

**Where does the answer come from?** A `"succeeded"` result holds the message at `result.result.message`. The final line prints the first text block of that message, or an empty string if it has no text block.